Before adding a search capability to a Claude API application, it helps to ask what is being sought. If the answer is information on the web, such as news about a product launch, with cited results, the fit is the web search tool. If the answer is a tool for Claude to call, discovered and then loaded on demand, the matching Claude Platform feature is the tool search tool.